A logistics company runs its shipment-tracking assistant on Claude Platform on AWS, and a platform engineer is scripting the setup of where telemetry gets exported. The script's role is refused at each step. These exports are configured as telemetry destinations under `/v1/organizations/telemetry_destinations`, and each route needs its own IAM action with the `aws-external-anthropic` prefix.

| Call | Action |
| --- | --- |
| `POST` on the collection | `CreateAccountTelemetryDestination` |
| `GET` on the collection | `ListAccountTelemetryDestinations` |
| `GET /{id}` | `GetAccountTelemetryDestination` |
| `POST /{id}` | `UpdateAccountTelemetryDestination` |
| `DELETE /{id}` | `DeleteAccountTelemetryDestination` |
| `POST /{id}/test` | `TestAccountTelemetryDestination` |
| `GET /{id}/workspaces` | `ListAccountTelemetryDestinationWorkspaces` |

A script that creates a destination and then tests it needs `aws-external-anthropic:CreateAccountTelemetryDestination` and `aws-external-anthropic:TestAccountTelemetryDestination`. All seven actions are account-scoped, so the statement uses `Resource: "*"`.